The JSON Canonicalization Scheme, published as RFC 8785 (https://www.rfc-editor.org/rfc/rfc8785), applies to the leaves of Anthropic's Access Transparency transparency log, which is in beta. A leaf is the entry that a new Access Transparency event (`anthropic_access` or `cmek_preserve`) becomes when it is appended to an organization's log. RFC 8785 covers the canonical JSON form used for those leaves, while the Merkle tree and proof algorithms come from a different standard, RFC 9162.